**Q: Substring checks are free, so I'd like to use them for everything in my Claude app's eval, including whether its written explanations are clear. Any reason not to?**

There is one for the clarity part. The rule for choosing a grading method is to take the cheapest option that genuinely measures what you care about, and both halves of that rule count.

A programmatic check, such as exact match or contains-substring, is deterministic and free. It's the right pick when the output is constrained, like a label from a fixed set. Clarity of an explanation is a property that needs judgment, and free-form prose has many valid phrasings, so a substring test would be brittle. Use a judge for that property, and don't let cost steer you to a programmatic check there.